`workflow_run.status_ended`, the last status event of a dynamic workflow run in Claude Managed Agents (beta), has no `error` field at its top level. Failure details sit inside `result`, and only when `result.type` is `"error"`:

```
{"type": "error", "error": {"type": ..., "message": ...}}
```

That object is the event's `result`, so its inner fields are `result.error.type` and `result.error.message`. The server writes the `message` as one short sentence containing nothing from the run, which makes it safe to log. Results of type `completed` or `stopped` carry no `result.error`.